The Claude Code Analytics API returns daily per-user Claude Code metrics to API customers who use the Claude Console. Requests to it are made with an Admin API key. It is the programmatic route to usage data for Console organizations, and it is distinct from the Claude Enterprise Analytics API, which serves the Enterprise plan and uses a key with the `read:analytics` scope.